The default 150,000-token compaction trigger looks much cheaper on Claude Haiku 5.5 once long context prices, which apply to prompts over 100,000 tokens, are taken out of the calculation. The trigger sets when the Messages API summarizes a conversation. Anthropic repriced its October 21, 2026 test with every prompt billed at the prices for prompts up to 100,000 tokens. Under that assumption the default would cost $0.00206 USD per request, where it actually cost $0.00605 USD, and a 90,000-token trigger would save just 12%.